The privacy-legal plugin's dpa-review skill, in Anthropic's claude-for-legal repository, includes a COPPA check. It applies to data from children under 13 collected by an operator of an online service directed to children or with actual knowledge. In that case, the skill says the Data Processing Agreement needs verifiable-parental-consent (VPC) flow-through, retention limits, deletion-on-request machinery, and a prohibition on behavioral advertising absent VPC. The check is one of the activity-based federal overlays asked about before the term-by-term review.